# Questions about failures in a C# Managed Agents client

The answers apply to Claude Managed Agents sessions driven from the C# SDK, whose beta event methods are under `client.Beta.Sessions.Events`. A custom tool is a tool that the client program runs on the agent's behalf.

**My custom tool threw an exception. What should the session receive?**
A normal result event marked as an error. Catch the exception, build a message such as `$"{call.Name} failed: {ex.Message}"`, and set `IsError = true`. That text is read by the agent.

```csharp
var result = new BetaManagedAgentsUserCustomToolResultEventParams
{
    CustomToolUseID = call.ID,
    Content = [new BetaManagedAgentsTextBlock { Text = $"{call.Name} failed: {ex.Message}" }],
    IsError = true,
};
await client.Beta.Sessions.Events.Send(session.ID, new() { Events = [result] });
```

Here `call` is the `BetaManagedAgentsAgentCustomToolUseEvent` and `ex` is the caught exception.

**The tool succeeded but produced nothing. What goes in `Content`?**
Use the same event type with `IsError` false, and put "(no output)" in the text block in place of a null or empty string.

**The stream showed a `BetaManagedAgentsSessionErrorEvent`. Is that the same thing?**
No. That event comes from the session to you, whereas a tool error result goes from you to the session. Log `error.Error.Type.Raw()` and keep enumerating. An idle or terminated event follows if the session gives up.

**`await foreach` over `stream.Enumerate()` finished without any exception. Is the turn complete?**
Not necessarily, as the event stream may close while the turn is still going. Keep a `done` flag that only a terminated event or a final idle event (one that is not requires-action) sets. After the loop, treat an unset flag as a call to reconnect:

```csharp
if (!done) throw new IOException("The stream ended before the turn did; reconnect.");
```